On a development machine, two things have to be true before the beta SDK clients for Claude Models on Google Cloud (Anthropic managed) can make a call as the developer. The developer's identity needs `roles/claude.user` on the project. The client also needs a Google access token, which it takes from Application Default Credentials, the Google mechanism these clients use for authentication. For local work those credentials come from one sign-in step, `gcloud auth application-default login`.